# Request ticket to the Google Cloud administrators

**From:** the team operating self-hosted Claude Managed Agents on GKE

**Purpose:** our server will send its model calls to Claude Models on Google Cloud (Google managed), selected with the provider value `vertex`.

## Settings we intend to use

```yaml
inference:
  provider: vertex
  region: global
  project_id: my-project
```

Please confirm both values. The `project_id` decides which project the calls are made in and which one pays for them. The `region` is mandatory; we chose `global`, and the alternative is a location of Google Cloud's Agent Platform that offers our models, such as `us-east5`.

## What we need from you

1. Enable the `aiplatform.googleapis.com` API in the project.
2. Enable the Claude models that our agents use in the same project.
3. Grant `roles/aiplatform.user` on the project to the identity that the server runs as.

## How the server finds that identity

It relies on Google Application Default Credentials. Those resolve to the file named by `GOOGLE_APPLICATION_CREDENTIALS`, or to the service account that Compute Engine, Cloud Run, or GKE attaches. We are not asking for a credentials file, because the Kubernetes server chart passes no Google Cloud variables (nor AWS or Azure ones). We will use workload identity.

## What we will do ourselves

- Create a service account that carries the workload identity annotation for Google Cloud. The chart's `values.yaml` names the annotation.
- Set `server.serviceAccountName` to that service account's name.

The chart has one more switch, `server.azureWorkloadIdentity`, which is set to `true` on Azure Kubernetes Service. Our GKE cluster doesn't call for that step.